**Q: Claude could read my Google Drive last week and now seems to have lost access. How do I fix it?**

Open your connectors at claude.ai/customize/connectors/yours and look at the Google Drive row. If Claude has lost access to your Google account, that row shows **Reconnect**. Select it and sign in to Google again. Should a reconnection error keep returning, start fresh: select **Disconnect**, found on the Google Drive connector's page or in its three-dot menu, and then connect again. To do that, go to the Connectors directory at claude.ai/customize/connectors, open **Google Drive**, select **Connect**, **Connect to Claude**, or **Add** (whichever appears), sign in to your Google account, and grant the requested permissions.